`extract` and `resolveLit` are functions that the doc-extract skill of the Claude for Healthcare plugin exposes to other skills already running in bun TypeScript, so they can import them instead of shelling out:

```ts
import { extract, resolveLit } from "../doc-extract/scripts/extract";
const lit = resolveLit([myRoot]); // also checks myRoot/node_modules/.bin/lit
const text = extract(lit, "/path/to/file.pdf"); // string | null
```

The call `resolveLit([myRoot])` also looks in `myRoot/node_modules/.bin/lit` for `lit`, the liteparse bin. `extract` takes that result and a file path and returns `string | null`.